**Q: The endpoint URL Terraform shows for our Anthropic telemetry destination has no `/v1/traces` on the end. I assume the API adds that path when it delivers. Correct?**

Correct, with one exception. In the `anthropic_beta_telemetry_destination` data source of the Anthropic Terraform provider, the top-level `endpoint_url` is the base URL of the destination's OTLP/HTTP endpoint, returned exactly as it was registered. On delivery, the API appends the per-signal path, such as `/v1/traces`.

The exception applies when `traces.endpoint_url` is set. That nested attribute holds the full URL that the API posts traces to, and in that case the path is not appended to the base URL. To work out where traces go, check `traces.endpoint_url` first. When it is `null`, traces go to `endpoint_url` with `/v1/traces` appended.